**Does the week we get for a Safety Case count business days, starting when we first notice it?**

No on both counts. Under Enterprise Frontier Safeguards (beta), you have 7 calendar days, so weekends count. The clock starts at the Safety Case's `created_at` value, which is the time Anthropic sent it, not the time your team saw it. Anthropic doesn't notify you automatically when it creates one, so a late discovery shortens the time you have left.

Finish the work before you answer. A response confirms that you investigated and identified the cause. If you found a violation, it also confirms that you have taken steps to ensure it does not happen again.